A supply chain supervisor worries that a halted quote request will leave her buyers with a vague refusal and no idea what to do next. She asks what they would actually be told if a drawing carried an export-control marking.

The `supplier-quote-request` skill in the Claude for Manufacturing plugin sets out three parts for Claude's report when it finds restricted data, meaning ITAR, EAR, export-controlled or otherwise restricted technical data. Claude is to report it as blocking, name what was found and where, and state the specific question that needs answering. That question is usually whether the candidate supplier holds the required registration and whether an export authorization covers the disclosure. The skill tells Claude not to assess eligibility itself, because that determination has a named owner at the plant, and the buyers' question goes to that person.